The EasyPost plugin for Claude can spend money on a user's behalf. Buying a label or adding insurance through the plugin charges the payment method on the user's EasyPost account. Its Claude marketplace listing describes a confirmation step for these purchases: Claude shows the carrier, service, and price and asks the user to confirm first.